**When does a connector-backed artifact refresh its data?**

*I reopened my Claude Code dashboard and for a moment it showed the earlier numbers, then they changed. Is that normal? And does it update while it's open?*

That's expected. An artifact that calls MCP connectors caches the responses in the viewer's browser. A reopened page draws itself immediately from those cached responses and then swaps in fresh results.

As for timing, the page fetches data when it loads. It can also refresh on an interval, or when a viewer uses a refresh control on the page. Connector calls from artifacts need Claude Code v2.1.209 or later and are available on Pro, Max, Ultra, Team, and Enterprise plans.